**If Anthropic operates the service, I assume the charges won't show up on our Google Cloud bill. True?**

That assumption is wrong for Claude Models on Google Cloud (Anthropic managed). Anthropic does operate the Claude API in this offering, but billing runs through Google Cloud Marketplace, and the charges land on your Google Cloud bill.

The same bill carries charges for Claude Models on Google Cloud (Google managed). The two differ in the billing route: Google Cloud Marketplace for the Anthropic managed offering, and Agent Platform usage billed by Google Cloud for the Google managed one. Whichever of the two you adopt, your Google Cloud bill is the place to look for the charges.